**How do I get a parsed record from Claude with evidence behind each value?**

Asking for pure JSON looks like the obvious route, yet it can cost the evidence. If a system or user prompt says something like "Return only a JSON object, no other text," the Claude API call succeeds, but few or no citations might come back. Structured outputs is also unavailable, because it is incompatible with citations. What works is to enable citations on the document, prompt for each field on a separate line, and convert the lines into structured data in application code. This technique is one-line-per-field extraction.